**Can I treat `server_timeout` as a guaranteed resume?**

*My handler reads the token directly whenever `stop_reason` is `server_timeout`, `max_tokens` or `pause_turn`. Those mean "paused", so Resumable Messages always hands me a token there, right?*

That assumption will break your handler. In the Resumable Messages beta on the Claude API, a response can stop with any of those three reasons and still have no token. When that happens, `stop_details.resumption` has a type other than `available`, such as `unavailable`.

Reverse the order of your checks. First see whether `stop_details.resumption.type` is `available`, and read `token` only then. Otherwise, fall through to `stop_reason` and take your no-token path. A response that stops with `model_context_window_exceeded` belongs on that path too, since it's also handled as a response that has no token.